Billing for Claude for Foundation Models runs through the developer's Anthropic account. The package is a beta Swift library that makes Claude a server-side model in Apple's Foundation Models framework, and the usage it generates is charged at standard API pricing. The organization therefore has to have one of two things in place: a credit balance that is still available, or a billing method that is active.